Because `oauth_scope` on a Workload Identity Federation rule fixes the Claude API endpoints that a minted access token may call, any request beyond that set is refused with HTTP 403. The minted token is the short-lived credential returned in exchange for an identity provider's JWT. As an example, a token from a `workspace:inference` rule reaches Messages and Models, but calling the Files endpoints with it returns 403, since Files is outside that scope.